# Service accounts in a workspace: the listing endpoint

An organization on Claude Platform can have several workspaces, and service accounts can be members of them. The Claude API answers the question "which service accounts belong to this workspace?" with List Service Account Workspace Members, one of the beta organization endpoints:

`GET /v1/organizations/workspaces/{workspace_id}/service_accounts`

The URL has a single variable part. `workspace_id` is a string, the ID of the workspace being examined. The caller authenticates with an OAuth access token that carries the `org:admin` scope, because Admin API keys are not accepted here.

A successful call returns an object with two top-level fields. `data` holds an array of `BetaServiceAccountWorkspaceMember` objects, one for each membership on the page. `next_page` is either a string, an opaque cursor for fetching the following page, or null when nothing is left. A sample 200 response, with placeholder values for the IDs, looks like this:

```json
{
  "data": [
    {
      "created_by_actor_id": "created_by_actor_id",
      "implicit": true,
      "service_account_id": "service_account_id",
      "type": "service_account_workspace_member",
      "workspace_id": "workspace_id",
      "workspace_role": "workspace_admin"
    }
  ],
  "next_page": "next_page"
}
```

Six fields appear on the sample entry. `service_account_id` and `workspace_id` name the two sides of the membership, `type` has the value `"service_account_workspace_member"`, `implicit` is a boolean, and `created_by_actor_id` appears as a string. The sixth, `workspace_role`, is part of every entry and gives the role that the service account holds in the workspace; `workspace_admin` is one such value. One request therefore shows both who is a member and in what role.